**Timestamps and metadata on `BetaSelfHostedWork`**

`BetaSelfHostedWork`, the Claude API's beta object for a unit of work in a self-hosted environment, has these RFC 3339 timestamps in addition to `acknowledged_at`:

- `created_at` (string): when the work was created.
- `started_at` (string or null): when execution started.
- `latest_heartbeat_at` (string or null): the most recent heartbeat.
- `stop_requested_at` (string or null): when a stop was requested.
- `stopped_at` (string or null): when execution stopped.

The object also has `metadata`, a map of user-provided string key-value pairs associated with the work item.